**Is a checkpoint signature failure in `axt-verify` ever just an outdated binary?**

In one case. On such a failure, `axt-verify` prints the key hash (8 hex digits) of each signature on the checkpoint served by the Access Transparency transparency log (in beta), plus the hash of the trusted key whose signature is absent or invalid.

In Anthropic's published key fingerprints, find the ECDSA key listed as signing on the date of the run. On a planned rotation's switch date, that is the old or the new key, whichever the checkpoint names. If the checkpoint has that key's hash while `axt-verify` trusts a different ECDSA key, install the release carrying the signing key.

Anything else, including a hash missing from the published fingerprints, is a security finding.